Daniel, an admin on Claude Enterprise at a media company, switched off Claude Cowork, the feature for delegating multi-step tasks, while he finished setting up roles. A producer then mentioned that Claude had just run code on her spreadsheet from an ordinary chat, and Daniel suspected the switch had failed.

It hadn't. Turning Claude Cowork off doesn't turn off the unified Claude experience, which brings Chat and Cowork together on Enterprise plans and has its own switch. With Cowork off, Claude can still run code and work with files from a chat if these three settings are on:

- `Chat and Cowork unified`
- `Chat`
- `Cloud code execution and file creation`

Daniel should review these three settings alongside the Cowork switch. The unified experience is not yet available to organizations with zero data retention, the HIPAA-ready configuration, or customer-managed encryption keys.